On Monday, the help desk at a diagnostics lab gets several tickets saying that two Claude tools people used last week have vanished. Over the weekend, the Primary Owner of the lab's Claude Enterprise organization changed a setting to bring sessions on employees' own computers under the HIPAA agreement.

The missing tools are Cowork in the cloud and Dispatch, and their disappearance is expected. The Primary Owner applied the HIPAA configuration to Claude Code (local mode) and Cowork (local mode). Once that configuration is applied, neither Cowork in the cloud nor Dispatch is available.

Before the change, both could be used in Claude Enterprise, but Anthropic's Business Associate Agreement (BAA) did not cover them, and that remains the position for organizations without the configuration. Staff can look to Cowork in Claude Desktop, which is covered with the configuration applied under BAA versions accepted after 12/2/25.